"Preserved thinking" names a Claude Fable 5.1 behavior: once earlier turns are edited, thinking blocks are invalidated. Edited history might or might not get a 400, and the scope of enforcement is decided per model. On Bedrock and Vertex, the 400 applies to accounts and projects whose first use of Claude there was on or after August 31, 2026. Earlier ones might or might not get it. A beta of opt-in controls exists on the Claude API, Claude Platform on AWS, Bedrock and Vertex, and Foundry is unconfirmed.